An embedded image can be refused as early as the token counting step, before any message is created on the Claude API. The rejection from `messages/count_tokens` mirrors exactly what the Messages API would do with the same block. This matching behavior applies to embedded image blocks that include the setting `"oversized_image": "error"`.